When legacy code is able to execute on the local machine, a rewrite can be tested by feeding identical inputs to the old system and the new one. The code-modernization plugin has Claude do this in addition to the module's tests. Old results go under `analysis/$system/equivalence/legacy/`, new results under `analysis/$system/equivalence/new/`, and a listing matches them up in pairs using paths relative to that equivalence folder. The format for the listing is documented at the top of `scripts/compare.py`. In the `modernize-transform` command, this listing is `analysis/$system/equivalence/cases.json`.